**Q: I'm fairly new to DevExpress. In my WinForms app I want a print preview, and I'd like users to be able to edit reports themselves. What does the Dx Reporting plugin offer for this?**

The Dx Reporting plugin for Claude has a skill for this, `devexpress-reports-winforms`, which is for integrating DevExpress Reports into WinForms applications. Two classes named in its description match your two goals. `ReportPrintTool` shows a report viewer or print preview, and `ReportDesignTool` opens the built-in End-User Report Designer, the designer intended for the application's end users. The names are similar and easy to swap, so keep them apart: the print tool is for viewing, and the design tool is for opening the designer.